A tech lead at a logistics startup has a large body of work ahead: many related changes that she would otherwise hand to separate Claude Code cloud sessions one by one. Her workaround is a spreadsheet listing which session is doing what, plus a row of browser tabs she checks in turn. Projects in Claude Code addresses that coordination burden. A project is one conversation in which Claude coordinates many cloud sessions for a body of work and reports back. Cloud sessions are Claude Code sessions that run in the cloud and keep running when she disconnects. With Projects she talks to Claude in a single conversation about the overall work, Claude coordinates the individual sessions, and its reports come back to her, which takes over the job her spreadsheet was doing.